Adaptive thinking on Claude Opus 5.6 is always on, so the model has no thinking-off mode. A request that contains `thinking: {"type": "disabled"}` returns a 400 error, and the result is the same at `low`, `medium`, `high`, `xhigh` and `max` effort. Code ported from a setup that ran without thinking should omit the `thinking` field, which the C# and Go SDKs spell `Thinking`. Effort, the parameter that sets how many tokens Claude spends, is then the main way to control how much Claude Opus 5.6 thinks and what each request costs.